**The sql-queries skill**

`sql-queries` is a skill in the Data Analyst plugin, kept at `data/skills/sql-queries/SKILL.md` in Anthropic's GitHub repository anthropics/knowledge-work-plugins. It guides Claude in writing SQL that is correct, performant and readable across the major data warehouse dialects, among them Snowflake, BigQuery, Databricks and PostgreSQL. The front matter at the top of the file names the skill and marks it as not user-invocable:

```yaml
name: sql-queries
user-invocable: false
```